**Q: A coworker told me the AWS Transform plugin doesn't just report problems in a repo, it fixes them as well. Is that true?**

Yes, your coworker has it right. The AWS Transform plugin in the Claude marketplace includes a feature called continuous modernization analysis. It scans your repositories for three kinds of findings: tech debt, security vulnerabilities, and upgrade opportunities. According to the plugin's listing, it then remediates them directly, so the work goes past producing a list of issues. This analysis is offered in addition to the plugin's migrations, such as mainframe COBOL to Java. The listing's example prompt for running it is "assess this codebase for tech debt".